**Polling for recently active remote sessions returns 400**

*Q: Added `order_by=updated_at` to my Claude Compliance API remote session call. Now it's a 400. Why?*

That ordering, which is how you poll for cloud sessions with new activity, comes with two conditions on `GET /v1/compliance/apps/sessions/remote`. The request has to include a lower bound, either `updated_at.gte` or `updated_at.gt`. Beyond that bound, `organization_ids[]` is the only filter permitted, so something like `user_ids[]` or `project_ids[]` has to go. Missing the bound or adding another filter yields a 400 `invalid_request_error`:

```text
order_by=updated_at requires updated_at.gte or updated_at.gt, and allows no other filter except organization_ids[].
```

Add the bound, strip the extra filters, and resend.